Wiping the credentials of a compromised Claude Enterprise MCP tunnel reaches past what the install holds: other backups are on the delete list, and so is your own certificate authority (CA) where you deployed one. The time to delete a backup is when no install uses that CA. One thing can survive the cleanup. When the security team asks for evidence, one copy goes into encrypted offline storage first, and that evidence copy stays.